**How to draft a threat model with the Claude Security plugin**

A threat model, in the Claude Security plugin for Claude Code, is a file that you can hand to later vulnerability scans. One command drafts it.

1. Start Claude Code at the root of your repository and enter:

   ```text
   /claude-security:threat-model
   ```

2. Answer the questions. Claude first reads your code and any scan report, and then asks about your system and about what else it may read. The options are folders, your connectors, or text that you paste.

3. Think before you allow connectors. When Claude reads them, its search terms leave your machine, and those terms can contain words taken from the scan report. Claude can also be misled by what it reads in a connector or in pasted text.

4. Review the draft. Choosing **Yes** saves it as `.claude-security/threat-model.md`. Check it before you do, because one wrong statement can hide a vulnerability from a later scan.

5. If a scan report exists, decide whether Claude should write `CLAUDE-SECURITY-PRECONDITIONS.md` in that report's folder. For each finding, the file marks the preconditions as `met`, `not met`, or `not shown` in the sources that Claude read.

6. When Claude is done, enter `/clear` before you run any other command of the plugin.

Saving the file doesn't ensure that a scan uses it. To be certain that a scan reads the threat model, name it in the request:

```text
/claude-security scan this repository, and read .claude-security/threat-model.md first
```